**Q: Our security engineer wants to know why Anthropic made a given call in our AWS account. We run Enterprise Frontier Safeguards with our own S3 bucket. Is there some label on the session?**

There is: the source identity. In customer-owned storage for Enterprise Frontier Safeguards (a beta feature), every time Anthropic assumes one of your bucket's IAM roles, the CloudTrail record of that call carries a source identity that names the kind of work being done. The label isn't limited to the first record. Each later call in the same session carries it as well, so your engineer can read the kind of work from any of them. The role-assumption records are in CloudTrail **Event history** in `us-east-2`.